Conversion is not correction when MCP tools are prepared for a self-hosted sandbox worker in Claude Managed Agents (beta). A 140-character tool name stays over the 128-character limit, and a tool called `read` still matches a built-in agent tool, until the developer trims or renames it. A schema containing `$ref` has to be inlined by the developer too. Names and descriptions are preserved as the server wrote them, and most schemas go through untouched, by the code that performs the conversion: the Anthropic SDK's client-side MCP helpers.